**When should my authorize endpoint skip our login form for someone adding our Claude connector?**

Skip it when Claude's request carries `idp_hint=claude`. Claude adds that parameter when the person clicks **Continue with Claude** in its dialog box, and it asks you to sign them in with Claude instead of showing your form. The request looks like this, where `CLAUDE_CLIENT_ID` is the client ID your server uses for Claude, not your OAuth app's client ID:

```text
https://auth.example.com/authorize?response_type=code&client_id=CLAUDE_CLIENT_ID&...&idp_hint=claude
```

If the person picks **Use a different login**, Claude leaves the parameter out, so its presence tells you that they chose Claude. Signing in with Claude is in beta, and parameters can change.